A co-founder reads each results table for a Claude-written fantasy-football recap newsletter and replies with the same two questions: which version leads, and what happens now?

One sentence pair under the table answers both. In an eval hill-climb, the cycle of editing a Claude app and rerunning a fixed eval, the example status table ends with a line that names the leader and the next experiment:

> Best so far: round 1 (test 0.70). Next: combine round-1 rule with `effort=medium` and re-check latency.

The first half gives the round with the top test score. The second half proposes a concrete step drawn from the rows above it. There, round 1's when-to-search rule reached test 0.70 at 19.5 s/turn, and round 2's `effort=medium` change scored 0.68 at 11.2 s/turn. The recap developer can close his own table in the same form.